**Q: A colleague told me to check the "Workspace geo" field in the Claude Console, but I've looked everywhere and it isn't there. We use Claude Models on Google Cloud (Anthropic managed). Is something broken with my account?**

Nothing is broken. On Claude Models on Google Cloud (Anthropic managed), the **Workspace geo** field doesn't appear in the Claude Console because the setting is not configurable on that platform. Every workspace there uses `"us"` as its workspace geo, the setting that determines where data is stored at rest and where endpoint processing such as image transcoding takes place.

Where the model runs is a different setting, called inference geo. Workspaces on this platform default to `"global"` inference. For US-only inference on Claude 4.6 and later models, set `inference_geo: "us"` on each request.